Rejected is a status for a Specification Enhancement Proposal (SEP), the document used to propose a major change to the Model Context Protocol (MCP). It means that the Core Maintainers rejected the proposal. The Core Maintainers are the same group that formally reviews SEPs with the In-Review status. Rejected is one of eight SEP statuses and is distinct from Withdrawn, where the author pulls the proposal.